**Focused commands and incremental refinement**

Anthropic's agentic coding guide advises Claude Code users to break complex tasks into sequential prompts, each with a single, clear objective. For an e-commerce system, the sequence is "Create the database schema," then "implement product catalog API," then "add shopping cart functionality." A related practice, incremental refinement, starts with basic functionality and improves it: a simple login form, then input validation, then password strength requirements. The guide says this builds better results than trying to specify everything upfront.